**SSH session reconnects in Claude Desktop v1.40609.0**

SSH session reconnects in Code were improved in Claude Desktop v1.40609.0 (2026-08-27). High-latency links no longer dropped their own connection, and a network change in the middle of a stream was noticed within seconds. An unreachable host stopped being re-dialed every few seconds in the background. The session also began to show the specific connection error together with a Try again button, replacing a generic message or an indefinite "Reconnecting…".